This Python SDK call is Get Slack Workspace in the beta Claude Tag API, available only to Claude Enterprise organizations:

```python
client = anthropic.Anthropic()

workspace = client.beta.organization.claude_tag.slack_workspaces.retrieve(
    "slws_011CZkZnWa7xPc3uJfZe5LgT"
)
```

If you swap in an ID taken from a channel setting's source and receive `404`, although the source says `slack_workspace`, check whether the channel is stored under an Enterprise Grid's ID. Such a channel inherits whatever an owner stored on the Grid, Slack's grouping of a company's workspaces. Look those Grid settings up in claude.ai.